**One of the setup objects for our MCP tunnel refuses to go away after `kubectl delete`. Argo CD, Claude Enterprise. Stuck?**

Not stuck. When an object left by a failed Argo CD setup sync stays after deletion, remove its `argocd.argoproj.io/hook-finalizer` finalizer. Editing the object with `kubectl edit` is one way to do it.

With the leftovers gone, start a new sync. It may fail immediately and show the same message as the first sync. In that case, sync one more time. All of this assumes that you already fixed the setup error from the `mcp-tunnel-setup` Job's log, which should come before any cleanup.